# Questions and answers: context, fields and conditions in the Claude Cookbook rule language

These answers cover the JSON rule language in the Claude Cookbook content policy enforcement guide (Python). All of its examples are synthetic.

**Which facts count as context?**
Context means placement facts that the platform supplies rather than facts extracted from the content. The fictional ad example defines four: `country` as a string, `state` as a string or null, `channel` as one of `display`, `social`, `video` or `email`, and `advertiser_tier` as `managed` or `self_serve`.

**Can a rule's `when` test the state or the channel?**
No. `when` says what is wrong with the content and reads extracted fields only. Placement tests belong in `scope`, which says where and for whom the rule applies and can read both context and fields. A scope can require `state` to equal `"NJ"` and `ad_category` to equal `"gambling"` at once.

**What can a condition express?**
Each leaf has the shape `{"field": ..., "op": ..., "value": ...}`, and leaves are grouped with `all`, `any` and `not`. Equality and ordering use `eq`, `neq`, `gt`, `gte`, `lt` and `lte`. The remaining operators are `in`, `not_in`, `contains`, `not_contains`, `regex` and `exists`.

**Is an API call needed to see scope at work?**
No model is involved in the engine, so hand-written rules will do. The guide's demo pairs an unscoped `flag` rule on bonuses over $1000 with this one:

```python
{
    "id": "nj_bonus_cap_block",
    "policy_text": "In New Jersey, sign-up bonuses over $1000 are blocked.",
    "action": "block",
    "scope": {"field": "state", "op": "eq", "value": "NJ"},
    "when": {"field": "bonus_amount_usd", "op": "gt", "value": 1000},
}
```

A $1500 bonus comes back as FLAG with context `{"state": "CA"}` and as BLOCK with `{"state": "NJ"}`. Setting `bonus_amount_usd` to `None` in New Jersey produces NEEDS_REVIEW.